Quantium's "digital twins" are AI twins of the company's leadership team, created to scale coaching capability throughout the organization. Anthropic's case study on Quantium's use of Claude says they provide consistent, high-quality feedback to team members before those team members present work to executives. Staff get help improving their work, and senior leaders are able to scale their coaching.